**How to set up the clients and build the embedding index for a Claude RAG system (Python)**

These steps follow the Claude Cookbook's retrieval augmented generation (RAG) guide, published July 2, 2024. You need API keys from both Anthropic and Voyage AI.

**1. Create the Claude client.** Set `ANTHROPIC_API_KEY` in the environment. The `api_key` argument shown below is the default, so you can leave it out and the client reads that variable itself.

```python
import os
import anthropic

client = anthropic.Anthropic(
    api_key=os.getenv("ANTHROPIC_API_KEY"),
)
```

**2. Create the embedding client.** The guide's `VectorDB` class, which stores chunk embeddings for search, builds a Voyage AI client in its constructor. A key you pass wins; otherwise `VOYAGE_API_KEY` is used.

```python
if api_key is None:
    api_key = os.getenv("VOYAGE_API_KEY")
self.client = voyageai.Client(api_key=api_key)
```

**3. Put the heading in front of each chunk.** The `load_data` method embeds heading and body together, and the original records are kept as metadata next to the vectors.

```python
texts = [f"Heading: {item['chunk_heading']}\n\n Chunk Text:{item['text']}" for item in data]
```

**4. Embed in batches of 128 with `voyage-2`.**

```python
batch_size = 128
result = [
    self.client.embed(texts[i : i + batch_size], model="voyage-2").embeddings
    for i in range(0, len(texts), batch_size)
]
self.embeddings = [embedding for batch in result for embedding in batch]
self.metadata = data
```

**5. Let the class reuse its work.** Embeddings, metadata and a `query_cache` dictionary of query embeddings are pickled to `./data/{name}/vector_db.pkl`. On a later call, `load_data` returns early if data is already in memory, and it reads the pickle if the file exists. Only when neither holds does it embed the chunks.